The desktop driver for a youth soccer league's scheduling program is finished, and its developer wants a first run where a volunteer approves each step.

With the Anthropic TypeScript SDK's beta computer toolset, he constructs his `BetaAbstractComputerToolset20260801` subclass with a `confirm` callback, required because it implements `type` and `key` (unless `configs` turns those tools off). The instance goes into the tool runner, which runs the agentic loop, and `finally` closes it. `MyDesktop`, `display` and `askUser` are his own code. This `confirm` asks a person before every call. He should read the toolset's safety steps before using anything but a throwaway machine.

```typescript
const client = new Anthropic();
const desktop = new MyDesktop(display, {
  confirm: (ctx) => askUser(`Allow the "${ctx.member}" tool?`)
});
try {
  const runner = client.beta.messages.toolRunner({
    model: "claude-opus-5-6",
    max_tokens: 1024,
    tools: [desktop],
    messages: [{ role: "user", content: "Open Saturday's fixtures." }]
  });
  for await (const message of runner) {
    console.log(message);
  }
} finally {
  await desktop.close();
}
```